Staying connected to Zoom's streaming servers requires the client to answer a server prompt on each of its sockets. Whenever a message with `msg_type: 12` arrives, the client replies with `msg_type: 13`, and failing to respond closes the connection. The rule covers the signaling WebSocket and the media WebSocket alike. The partner-built Zoom plugin for Claude in anthropics/knowledge-work-plugins names these the Keep Alive Request (12) and Keep Alive Response (13) of the Zoom RTMS heartbeat.